**Q: Is there a way to make Claude work less hard on later turns without throwing away my prompt cache? Our conversations get long.**

Yes. The Claude API has a beta feature for this, called per-message effort, available on select models. You add a system message to the conversation, and that message carries a new effort level for the turns that come later. The request's top-level effort value stays exactly as it was. Because nothing ahead of the new message changes, the cached prefix (the earlier part of the prompt stored in the prompt cache) still matches, and you keep the cache. Requests that use the feature need the `mid-conversation-output-config-2026-07-01` beta header.